**I assume I have to paste a Faraday API key into Claude to make the connector work. Where does it go?**

There is no key to paste. The Faraday connector authenticates with OAuth 2.0, and no API keys are stored in Claude. The first time you use the connector, Claude opens a browser, where you sign in to Faraday and authorize access. You need a Faraday account for that sign-in. The account you authenticate as also sets the boundary for the connector, because its marketplace listing says every tool operates only within that account.